`/kb-article` is a skill in the customer-support plugin, which lives in Anthropic's GitHub repository anthropics/knowledge-work-plugins. It drafts a publish-ready knowledge base (KB) article from one of three starting points: a resolved support issue, a common question, or a documented workaround. The skill structures the content for searchability and self-service, so that customers can find the article and use it on their own.